A field-service app lets technicians ask questions about a very long elevator maintenance manual. The prompt template starts with the instructions and the technician's question, then appends the manual, and the developer is looking for a way to get better answers.

Reordering the prompt is the change to make. When you send Claude large documents or data-rich inputs (20k+ tokens), place them near the top of the prompt, above the query, instructions, and examples. This placement improves performance across all Claude models.

```xml
<documents>
  <document index="1">
    <source>maintenance_manual.pdf</source>
    <document_content>
      {{MANUAL}}
    </document_content>
  </document>
</documents>

Answer using the manual above. What is the procedure for adjusting the door sensor?
```

The manual now comes first, and everything that tells Claude what to do with it follows, including any sample answers that the developer adds later.